Facing a long list of candidate models and an unfamiliar scanning framework, a solo developer is unsure where an AI assistant helps beyond typing code. The Custom Universe team, third at Anthropic's June 2026 Build Day hackathon with an engine that turns phone photos into 3D scenes, advised builders to use Claude to choose their tools, not just to write the code. Claude Opus 4.8 built their project end to end and operated the remote NVIDIA H100 that ran the model throughout the hackathon. The team also used Claude to research which models produced the right output. For Apple's RealityKit, which captured phone-scanned objects, Claude built the pipeline into the web app. Mauricio Pereira recalled the request: "We asked Claude: add this to the pipeline."